Two leftovers need their own removal step after a Compliance API delete in a Claude Enterprise organization, and only one has an endpoint. Cowork scheduled tasks outlast the deletion of a classic claude.ai project (`is_coordinated: false`); the API has no way to delete them, but each task's owner can do so in claude.ai. Code artifacts outlast the deletion of a chat, both those that Claude made there and those that a user made by sharing the chat's content. For these, the call to make is Delete code artifact.